**The Configuration tab and secret replacement in Claude Code self-hosted environments**

An environment's **Configuration** tab is where an Owner creates a new environment secret and revokes the old one after a suspected compromise; the new secret is then rolled out. Do this after revoking the suspect session's token. Anthropic refuses every orchestrator and runner still on the old secret, and that includes on-demand runners from its work orders. The runners exit, which interrupts their sessions. Claude Code self-hosted environments are in public beta on Team and Enterprise plans.